**Anything new worth experimenting with once our multi-step research agent is off Claude Opus 4.5 and running on Claude Opus 5.6?**

Try task budgets. The Claude Opus 5.6 migration checklist suggests them for agentic work such as yours, and it makes that suggestion to teams coming from Claude Opus 4.8, Claude Opus 4.7, Claude Opus 4.6, Claude Opus 4.5 or Claude Opus 4.1. The feature is in beta, and the item asks you to try it. Don't confuse task budgets with thinking budgets: Claude Opus 5.6 rejects thinking budgets, so code from Claude Opus 4.5 has to replace those with an effort level. Run your task budget trial in a development environment before production traffic moves.